Message copy that follows a brand's voice can be drafted in two ways from an assistant such as Claude: by following the brand voice settings in the Attentive account, or by following guidance the marketer supplies. Tracked short links can be created as well. Both capabilities make up the copy generation features of the Attentive MCP server, listed in the Claude marketplace as Attentive.